A context window, the amount of text a language model can reference while generating output, comes in larger and smaller sizes, and the size has practical effects. With a larger one, the model can take in and answer prompts that are longer and more complex. With a smaller one, longer prompts might exceed what the model handles well, and coherence over an extended conversation might suffer. The concept applies to language models in general and is not unique to Claude.